**Refusal fallback middleware retry errors: Python, TypeScript, Java, Go, PHP**

The client-side refusal fallback middleware (beta, Claude SDKs) raises the error in these five languages when a non-streaming retry fails. Python, TypeScript, and Java simply raise it. Go and PHP raise it as well, with one extra step: if the error is a 400 and the retry included a credit token (the token that comes with a refusal), they first send that retry once more without the token.